Every Friday, Hannah reports to the owners of a garden supply business. A few weeks ago she reworked several product guides so AI assistants might pick them up, and the owners keep asking whether that effort paid off and which rivals get mentioned instead.

The `weekly-ai-visibility-report` skill in Atlan's "AEO Skills: AI Visibility Audit and Reports" plugin for Claude produces a report with those answers. Each weekly report covers AI citations and brand mentions, the competitors cited instead, and whether past fixes worked. The skill is meant for requests such as a weekly AEO (answer engine optimization) report, AI share of voice, or sharing a report. Hannah can ask Claude for the weekly report and bring it to her Friday meeting with the owners.